A climate modeler needs data from a service that requires a key and has no connector to sign in through. Her jobs run on a lab workstation she linked to Claude.

Claude Science (beta, paid Claude plans) has a fallback. If there's no connector and she accepts the risk, Claude can use an API key from a file on her own compute, which here is the workstation. Claude asks first and then tells her how to save the key.

**Warning:** keeping a key in a file isn't recommended. Any code able to read the file, including a malicious package, could send the key to any site it can reach. If she goes ahead, she should use a key with limited access that she can revoke, and she should never paste it into the chat.